**Q: So I kicked off an nf-core pipeline this morning and it fell over while trying to fetch a container. What should I try, especially if the machine can't get online?**

For a failed container pull, the troubleshooting reference of the nextflow-development skill (bio-research plugin, Anthropic's knowledge-work-plugins repository) lists three remedies. One is to check network connectivity. Another is to try Singularity instead of Docker by running the pipeline with `-profile singularity`. The third covers offline use, which is your case if the machine has no network access: download the pipeline with the `nf-core download` command.

```bash
nf-core download <pipeline> -r <version>
```

Replace `<pipeline>` with the name of the nf-core pipeline and `<version>` with the version you want.